**Q: When using the antibody data to annotate totalVI clusters, the idea is to average each marker's denoised signal within each cluster, correct?**

Correct. For the protein side of CITE-seq cell type annotation, the totalVI reference in the scvi-tools skill of Anthropic's Bio-Research plugin computes mean denoised protein expression per Leiden cluster from `adata.obsm["protein_denoised"]`. It does this for every protein whose name contains CD3, CD4, CD8, CD19 or CD14, matching on part of the name rather than the full name.

```python
for i, protein in enumerate(adata.uns["protein_names"]):
    if any(m in protein for m in ['CD3', 'CD4', 'CD8', 'CD19', 'CD14']):
        print(f"{protein}: cluster means")
        for cluster in adata.obs['leiden'].unique():
            mask = adata.obs['leiden'] == cluster
            mean_expr = adata.obsm["protein_denoised"][mask, i].mean()
            print(f"  Cluster {cluster}: {mean_expr:.2f}")
```